When a call to your MCP server fails somewhere between Anthropic and the server itself, begin by checking whether the outbound connection to the tunnel edge works. After that, look at the inner TLS between Anthropic and your proxy. Leave routing and IP validation toward the upstream MCP server for last. This sequence is the three-layer diagnostic order for MCP tunnels, a research preview feature of Claude Platform.